**Turns and requests in Resumable Messages**

A turn is Claude's reply to the conversation so far, and a request is one call to the Claude API. Resumable Messages, a beta feature with the beta header `resumption-2026-10-08`, lets one turn stretch over several requests. The feature is opt-in: a request enables it, so the developer decides whether a workload uses it. Supported models include `claude-opus-5-6`, `claude-sonnet-5-6`, `claude-haiku-5-5` and `claude-opus-4-8`.

A request that enables the feature can pause, with or without streaming, for example at `max_tokens` or at the server timeout. When the turn can be picked up again, the paused response carries a token in `stop_details.resumption`:

```json
{"type": "available", "token": "..."}
```

A later request, called the resuming request, continues the same turn. Spreading a turn over several requests raises three questions, and the feature has rules for each of them.

The first is cost. A turn may consist of two or more requests, and the pricing rules of Resumable Messages describe how those requests are billed. A cost estimate that counts one request per reply has to be checked against them.

The second is consistency. The request rules state which fields can change across the requests of a turn, so code that edits a request between a pause and its resumption should confirm each edit against them.

The third is the token itself. It has a lifetime and a size, both defined among the feature's request limits. An application that stores tokens to resume later has to account for both values.

Besides the Claude API, the beta is offered on Amazon Bedrock, Claude Platform on AWS, Claude Models on Google Cloud (Anthropic managed and Google managed) and Microsoft Foundry. It isn't available on Amazon Bedrock in AWS GovCloud, and through `bedrock-runtime` it works with InvokeModel only, not Converse.